**Reading a research assistant's output with a critical eye**

An editor reviews text from an assistant built on Claude Fable 5.1. The paragraphs are lengthy and tightly packed, a multi-option comparison in chat has too little structure, and a summary repeats a retrieved article's phrasing with no quotation marks. Later, a summary written for client-side compaction omits a decision made earlier in the conversation. All four are known behaviors of Claude Fable 5.1: writing density, chat formatting, quoting of retrieved sources, and lossy compaction summaries. For the last, the prompt should spell out what the model must keep.